Before citing a research summary in a funding proposal, a small-business owner wonders how much of it rests on solid references and how much on dubious web pages. If the summary came from the `/summarize` slash command of the research-agent demo in Anthropic's GitHub repository anthropics/claude-agent-sdk-demos, its sixth and last part addresses that question:

```markdown
### 6. Source Quality Assessment
- Most reliable sources found
- Any questionable sources to note
- Overall confidence level
```

The command tells Claude to name the sources that proved most reliable, to flag any that look questionable, and to state an overall level of confidence. The demo's Researcher subagents gather their information through web search and save it in `files/research_notes/`, and those notes are what the command reads when it builds the summary.